**Q: The server already holds my conversation in a message thread, so prompt caching is automatic, right?**

It isn't. Message threads (beta, Claude Messages API) shrink requests by storing the conversation briefly, but they cache nothing on your behalf. To cache each turn with the SDK thread helper, pass the optional top-level `cache_control` when you create it. In Python (`anthropic` 2.2.0 or later):

```python
import anthropic

client = anthropic.Anthropic()

thread = client.beta.messages.thread(
    model="claude-opus-5-6",
    max_tokens=16000,
    cache_control={"type": "ephemeral"},
    system="You are a support agent for Acme. Keep replies short.",
)
```

The TypeScript spelling is `cache_control: { type: "ephemeral" }`. Top-level `cache_control` is a fixed field of a thread, so its value has to stay the same on all of that thread's requests.